**Decision guide: choosing a Zoom skill by what the product does**

The "Choose Your Path" table in `zoom-general`, a reference skill in the partner-built Zoom plugin from Anthropic's knowledge-work-plugins repository, maps a developer's goal to the skill that covers it. These questions work through its meeting, media and product rows.

*Does the product show Zoom meetings or video?* To embed Zoom meetings in an app, use `zoom-meeting-sdk`. To put a custom web UI around a real Zoom meeting, use `zoom-meeting-sdk-web-component-view`. A custom video experience on Web, React Native, Flutter, Android, iOS, macOS, Unity or Linux belongs to `zoom-video-sdk`, and pre-built UI components for Video SDK come from `zoom-ui-toolkit`.

*Does the app run inside the Zoom client?* That case goes to `zoom-apps-sdk`.

*Does it need meeting media?* Live audio, video and transcripts from meetings are handled by `zoom-rtms`. Media that has been uploaded or stored is transcribed with AI Services Scribe through the `scribe` skill.

*Does it need checks before a user joins?* Browser, device and network preflight diagnostics are the job of `probe-sdk`.

*Is it built for customer support or chatbots?* Collaborative browsing for support uses `zoom-cobrowse-sdk`. Contact Center apps and channel integrations use `contact-center`, and Virtual Agent chatbots for web or mobile use `virtual-agent`.

*Is it about calls or chat?* Zoom Phone integrations, covering Smart Embed, the Phone API, webhooks and URI flows, route to `phone`. Team Chat apps and integrations route to `zoom-team-chat`.